A hobbyist who bets on Kalshi with her own savings likes the idea of an assistant that researches large trades. Her worry is practical: she does not want a research question to turn into an actual bet or a transfer out of her account.

The Polywhaler plugin for Claude is limited in a way that answers this. None of its tools can place orders, move money or access a trading account. Apart from the watchlist, every tool is read only, so looking up whale trades, wallets, markets or forecasts only retrieves information.

The watchlist is the list of wallets that she follows in Polywhaler. Claude can follow and unfollow wallets on it if she allows that when she connects. The ban on orders, money movement and trading account access covers all the tools, so any trade she decides on has to be placed outside the plugin.